Legitimate interests in providing business contact data are the basis that Common Room gives for its enrichment and Prospector data, and this applies to licensed vendor datasets and publicly available sources alike. Data from a workspace's connected CRM, product, community and website tools is handled differently: Common Room processes it on the customer company's behalf, under the agreement between the two. Both kinds feed the contact data used by the Common Room plugin for Claude, according to the plugin's README.